Every hour, a city's public works hotline app takes in a flood of short reports about potholes, broken streetlights and missed trash pickups. The developer's keyword rules keep sending "light out over the crosswalk" to the wrong crew, and residents expect an immediate confirmation of where their report went.

Claude Haiku 5.5 fits this job. Released October 7, 2026, it is built for high-volume, latency-sensitive work, meaning many requests where response time matters. Its intended uses include classification, extraction, routing and subagent tasks, in which a larger agent hands off a smaller piece of work.

The hotline needs three of those uses: label the type of problem, pull out the street address, and choose the department. On the Claude API, the developer selects the model with the ID `claude-haiku-5-5`.